A developer who has switched Claude Code to a Claude Enterprise organization may find that usage still bills to the old Claude Console organization, even though `/login` seemed to work. The cause is a leftover Console credential, which wins over the new sign-in without any warning. To prevent it, clean up first: search shell profiles, dotfiles and CI configs for the environment variables `ANTHROPIC_API_KEY` and `ANTHROPIC_AUTH_TOKEN`, and delete any `apiKeyHelper` setting. Leave CI credentials in place until the pipelines have either a retained Console org or an Enterprise token.